# IP Clauses and Indemnity Clauses Compared in /review-contract

In the legal plugin of Anthropic's knowledge-work-plugins repository, the `/review-contract` skill treats intellectual property (IP) and indemnification as separate review areas, though IP infringement is one of the listed indemnity triggers. The skill's output is not legal advice and needs review by qualified legal professionals.

| | Intellectual property | Indemnification |
|---|---|---|
| Starting check | Ownership of pre-existing IP, which each party should retain | Whether the indemnity is mutual or unilateral |
| Scope | IP developed during the engagement, work-for-hire provisions, and license grants (scope, exclusivity, territory, sublicensing rights) | Triggers: IP infringement, data breach, bodily injury, breach of reps and warranties |
| Further checks | Open source considerations, and feedback clauses (grants on suggestions or improvements) | Any cap, notice requirements, rights to control the defense and to settle, and whether the indemnitee must mitigate |

All four common IP problems involve excessive breadth. An assignment may be wide enough to capture the customer's pre-existing IP. Work-for-hire language may extend beyond the deliverables. An unrestricted feedback clause may grant a perpetual, irrevocable license, and a license may be broader than the business relationship needs.

Indemnification has its own version of overreach. Cover for "any breach" is too broad in the skill's view, because it essentially turns the liability cap into uncapped liability. Claude is told to examine how the indemnity relates to the limitation of liability clause, and the skill notes that indemnities are often subject to the overall cap but sometimes uncapped.

The two areas overlap in one listed issue: an IP infringement indemnity that runs one way when both parties contribute IP. The remaining indemnity issues are having no right to control the defense of claims and obligations that survive termination indefinitely.